`client.beta.memory_stores.memories.create(store_id, path=..., content=...)` adds a memory, one text file, to a Claude Managed Agents memory store (public beta). The operation is addressed by path: the new memory is created at the `path` given. The store ID is the first positional argument. In the Python SDK:

```python
mem = client.beta.memory_stores.memories.create(
    store.id,
    path="/preferences/formatting.md",
    content="Always use tabs, not spaces.",
)
```